**If Claude reasoned on a turn while summary #1 was in context, is that reasoning lost once summary #2 takes over?**

Not if the second compaction meets the conditions. On models with preserved thinking, thinking produced while a compaction block is in place is bound to that block, and it stays valid through later compactions that run on a model with preserved thinking, leave the kept turns directly following and unchanged, and use the same `system` and `tools`.

When you compact again on the Claude API (beta, `compact-2026-09-04`), the new block covers the old summary plus every message after it in the compaction request. Whatever you leave out of that request becomes the new block's kept turns. To keep that turn's thinking in play, omit the turn from the second compaction request.